**Don't run browser calls concurrently**

Code that fires off all `tool_use` blocks at once, as it might for parallel tool use, is wrong for the Claude API's browser use tool (`browser_toolset_20260801`). Consider a response containing these calls:

```text
left_click  {"target": {"type": "ref", "ref": "ref_3"}}
type        {"text": "install"}
key         {"text": "Enter"}
```

They must be executed top to bottom, with execution ending at the first call that fails. Such a turn is called a batch action, and only this manner of execution separates it from parallel tool use, whose response shape it shares.